**Pulling dates and parties out of meeting minutes, each with its own reference**

*Total beginner. How do I get Claude to show where every value came from?*

Enable citations on the document in your Claude API request, so that response text comes with pointers to supporting passages. Then name the fields in the prompt and ask for a line-based answer:

```text
Extract these fields from the document: meeting_date, chairperson.
Answer with one line per field in the form "field: value", and cite the document for each line. After the colon, write only the value, with no explanation or quotation.
```

Your application converts the resulting lines into structured data itself. Two shortcuts don't work: structured outputs combined with citations return a 400 error, and a JSON-only prompt might yield few or no citations. Check afterwards that every field has a value and a citation, since the API guarantees neither.